Raising the Claude Code effort level, the setting for how hard the model works, above the default makes sense in two situations. One is a task that should take a long time and require many turns and double-checking. The other is a task that you cannot quickly check yourself, where more self-checking from the model is wanted. Move up a single level, rerun the task, and stop once the model starts finishing the things you think it should.